Entering and leaving the immersive Layers API view in a Zoom App takes one awaited SDK call in each direction. For entry, the app asks for a rendering context whose `view` is `'immersive'`. For exit, it clears that rendering context.

```javascript
await zoomSdk.runRenderingContext({ view: 'immersive' });

await zoomSdk.clearRenderingContext();
```

Here `zoomSdk` is imported from `@zoom/appssdk`. The partner-built Zoom plugin's in-meeting apps guide, in the anthropics/knowledge-work-plugins repository, labels `runRenderingContext` as the call that starts Layers mode and `clearRenderingContext` as the call that stops it.